A session in Claude Managed Agents stays useful once its run is over: left in place, it is the debugging record shown in the Console session viewer. For that reason the sensible default is to keep finished sessions. Archiving cannot be undone and deletion is permanent, so either step belongs to an explicit decision by the person who owns the work, not to routine cleanup.